**`scroll` and `scroll_to` in the browser toolset**

`scroll` and `scroll_to` are two separate actions in the `browser` toolset of the Claude platform's beta Messages API. `scroll` scrolls at a position in the browser viewport, and its `target` must be a coordinate target, meaning an `x` and `y` point. `scroll_to` brings an element into view, and its `target` is an element reference.

```json
{"scroll_direction": "down", "target": {"type": "coordinate", "x": 400, "y": 300}}
```

```json
{"target": {"type": "ref", "ref": "ref_7"}}
```

The first object is an input for `scroll`, the second for `scroll_to`.